Before any results appear, a SOX test workpaper has to say which control is being tested and how. That means an ID, an account of what is done, by whom and how often, the frequency, the risk and assertion covered, and whether the control is manual, automated or IT-dependent manual. It also means the objective, the procedures step by step, the expected evidence, and how and why the sample was chosen. The audit-support skill in Anthropic's finance plugin labels these two groups control identification and test design.